Archive Federation Issuer, the beta Claude API endpoint `POST /v1/organizations/federation_issuers/{federation_issuer_id}/archive`, checks whether workload identity federation rules still use the issuer. If any live federation rule, meaning one that has not been archived, references the issuer, the endpoint rejects the request with HTTP 400. A federation issuer here is a registered external OIDC identity provider. Archive the referencing rules first, or recreate them against another issuer.